**A 400 that appears after raising effort to `xhigh`**

A Claude API request to Claude Opus 5 works at `high` effort and fails with a 400 once the effort becomes `xhigh` or `max`. One thing to check is whether the request also turns thinking off. Claude Opus 5, which thinks unless told otherwise, permits that only up to `high`. Either lower `output_config.effort` again or remove `thinking: { type: "disabled" }`. The rejected pairing in TypeScript:

```typescript
// Returns a 400 on Claude Opus 5
thinking: { type: "disabled" },
output_config: { effort: "xhigh" },
```